**Q: Same payload, two results. `"thinking": {"type": "adaptive"}` is fine on the Messages API with Claude Opus 5.5, but it gets a 400 when our older service sends it through Claude's OpenAI SDK compatibility endpoint. Bug?**

No, that 400 is expected. The OpenAI SDK compatibility endpoint rejects the thinking type `"adaptive"`, so that value can't be used there to ask for adaptive thinking, the mode in which Claude determines whether and how much to think.

Your JSON isn't malformed. The two endpoints differ in what they accept: the Messages API takes `"adaptive"` for Claude Opus 5.5, and the compatibility endpoint doesn't. For the older service, pick a value from Anthropic's OpenAI SDK compatibility documentation, which lists the ones that work. To keep sending `"adaptive"`, make that call on the Messages API.